**An accepted diff in VS Code needs to be redone**

Suppose you accept a diff from Claude Code in VS Code, and the editor doesn't confirm soon enough that your own changes to that file were saved. Saving the file yourself in VS Code comes first. With that done, tell Claude to repeat its edit. The message to recognize contains the text `their editor did not confirm in time that it had saved their own changes to the file`.